At a small tutoring startup, Diego's Go backend builds raw HTTP requests to /v1/user_profiles on the Claude API. One hand-written function adds a record, another fetches them all, and each decodes JSON into structs that he wrote himself. He wants typed calls in their place.

The Anthropic Go SDK (anthropic-sdk-go) exposes this endpoint as `client.UserProfiles`. To create a user profile, `client.UserProfiles.New` sends POST /v1/user_profiles and returns a `*anthropic.UserProfile`. To list profiles, `client.UserProfiles.List` sends GET /v1/user_profiles and returns a `*pagination.PageCursor[anthropic.UserProfile]`. Neither method takes an ID; each takes a context and its own params struct.

```go
// newParams is an anthropic.UserProfileNewParams.
// listParams is an anthropic.UserProfileListParams.
profile, err := client.UserProfiles.New(ctx, newParams)
if err != nil {
	return err
}
page, err := client.UserProfiles.List(ctx, listParams)
```

Each call also returns an `error` as its second value.